**Q: What steps does Claude go through between my prompt and the finished piece when it uses the algorithmic-art skill?**

The algorithmic-art skill in Anthropic's anthropics/skills repository lays out a path from user request to algorithmic philosophy to implementation. An algorithmic philosophy is a written computational aesthetic that the code then expresses. The process has five steps:

1. Interpret the user's intent, asking what aesthetic is being sought.
2. Create an algorithmic philosophy of 4-6 paragraphs describing the computational approach.
3. Implement it in code by building the algorithm that expresses the philosophy.
4. Design appropriate parameters, deciding what should be tunable.
5. Build matching UI controls, such as sliders and inputs, for those parameters.

The skill treats each request as unique.